**Q: Since the Claude API leaves scheduling to me, what's the rule of thumb for deciding which tool calls from one turn can overlap?**

Look at what each tool does. Operations that are independent and read-only, such as a `get_weather` call and a `get_time` call, are usually safe to run in parallel, and overlapping them lowers latency.

Be more careful with tools that have side effects, that share state, or that have ordering requirements. Those might be better run sequentially. If Claude returns a `write_file` call followed by a call that reads the same file, running both at once could read stale content, so take them in order.

You may mix strategies inside one batch. This freedom doesn't extend to the computer use and browser use tools, whose batched calls must run sequentially.